To address new problems or concerns, the Free Software Foundation may issue new or revised editions of the GNU General Public License. Their details may change, but they will stay similar in spirit to version 3, and each carries its own distinguishing version number. This provision is section 14 of GPLv3, "Revised Versions of this License", which appears in the third-party notices of anthropics/skills because FFmpeg 7.0.2 is listed there under that license.